**Reading the scan result after creating a Plugin**

A finished scan that produced a warning about credential exposure is what the sample response to `POST /v1/organizations/plugins` (Create Plugin) shows: the `status` is `completed`, the `assessment` is `warn`, and the `reason` is `credential_exposure`.

```json
{"assessment": "warn", "reason": "credential_exposure", "status": "completed"}
```

On the returned Plugin object, these three values are held in the field named `content_scan`. Create Plugin is part of the Plugins API, which only Claude Enterprise organizations can use; it is closed to Claude Platform (Claude Console) organizations and to organizations with HIPAA readiness enabled.